**Q: I'm new to the Zoom Video SDK on Windows. I figured I only had to override the callbacks I care about, like join and leave, but the compiler says "Cannot instantiate abstract class". Isn't overriding a few enough?**

No. A class derived from `IZoomVideoSDKDelegate`, the interface through which the SDK delivers events, has to implement every delegate method, and there are 80+ of them. Leaving any out produces that build error. The troubleshooting guide in the partner-built Zoom plugin (`anthropics/knowledge-work-plugins`) says to implement them all, and its example gives the overrides empty bodies:

```cpp
class MyDelegate : public IZoomVideoSDKDelegate {
    void onSessionJoin() override { }
    void onSessionLeave() override { }
    void onError(ZoomVideoSDKErrors, int) override { }
    // ... all 80+ methods
};
```